**Q: I'm pretty new to this. My Claude Code slash command needs to see a file and also the current Git status. How do I get those into the prompt?**

Claude Code slash command files have a syntax for each, described in the plugin-dev command-development skill. Writing `@path/to/file` includes that file's contents. An exclamation mark followed by a command in backticks executes the bash command and includes its output. The file syntax also works with an argument: one of the skill's examples reads `Generate documentation for @$1`, where `$1` is the first positional argument. For bash execution, the skill shows this Git command:

```markdown
---
description: Show Git status
allowed-tools: Bash(git:*)
---

Current status: !`git status`
Recent commits: !`git log --oneline -5`
```